The operations manager of a small software firm wonders whether staff will really use AI tools if the company provides them. She looks for a business of similar size where both general staff and developers picked them up.

Pelanor is such an example, according to Anthropic's case study. The small European company sells a FinOps platform, built on Claude, for understanding cloud spending, and it also integrated Claude throughout its own operations. Since launch, Pelanor has used Claude.ai across the organization. The case study also reports universal adoption of Claude Code across Pelanor's development team within days of Claude Code's release. The two claims have different scopes, which the manager should keep apart: Claude.ai use covered the organization, while the universal Claude Code adoption was among the developers.